**How many tools does the Mixpanel connector give Claude? I heard it was 20.**

That figure is correct. The Mixpanel connector's page in the Claude marketplace lists 20 tools. Sorted by subject, one deals with projects, three with events, three with properties, three with tags, two with issues, one with the Lexicon URL, two with queries, one with reports, three with dashboards and one with user replays data. The names follow a verb-and-object pattern joined by hyphens, as in Get-Projects, Edit-Property, Rename-Tag, Dismiss-Issues, Run-Query and List-Dashboards. Eleven of the 20 begin with "Get", and the rest begin with Edit, Create, Rename, Delete, Dismiss, Run or List.